# Worked example: an inventory with the Anthropic Go SDK

A team wants one Go struct that holds three listings from the beta namespace of anthropic-sdk-go: its environments, its sessions, and the versions of one agent. The work lies in giving each field the right page type.

```go
type inventory struct {
	environments *pagination.PageCursor[anthropic.BetaEnvironment]
	versions     *pagination.PageCursor[anthropic.BetaManagedAgentsAgent]
	sessions     *pagination.BidirectionalPageCursor[anthropic.BetaManagedAgentsSession]
}

var (
	inv           inventory
	err           error
	envParams     anthropic.BetaEnvironmentListParams
	versionParams anthropic.BetaAgentVersionListParams
	sessionParams anthropic.BetaSessionListParams
)

if inv.environments, err = client.Beta.Environments.List(ctx, envParams); err != nil {
	return err
}
if inv.versions, err = client.Beta.Agents.Versions.List(ctx, agentID, versionParams); err != nil {
	return err
}
if inv.sessions, err = client.Beta.Sessions.List(ctx, sessionParams); err != nil {
	return err
}
```

The first call sends GET /v1/environments and needs no ID. An environment is created on the same path with the other verb: `client.Beta.Environments.New(ctx, params anthropic.BetaEnvironmentNewParams)` sends POST /v1/environments and returns one `*anthropic.BetaEnvironment` instead of a page.

Versions belong to a particular agent, so the second call takes `agentID` and requests GET /v1/agents/{agent_id}/versions. The page holds `anthropic.BetaManagedAgentsAgent` values. `client.Beta.Agents.Versions` offers `List` and nothing else.

The third field is the exception. `client.Beta.Sessions.List` sends GET /v1/sessions and returns a `pagination.BidirectionalPageCursor`, so declaring `sessions` as a `pagination.PageCursor` would not compile. If the team later adds fields for environment work or for session events, those fields follow the first two and use `pagination.PageCursor`.